Giving Claude expertise in a particular domain, such as handling Excel spreadsheets or keeping to an organization's brand guidelines, can be done by packaging instructions, scripts and resources into a folder. Anthropic says Claude finds such a folder and loads it dynamically once a task makes it relevant, and it compares the folder to a specialized training manual. These folders are called Skills, as defined in the guide "Skills explained," which Anthropic dated March 5, 2026.